A front-end developer is designing the error banner for a sandbox scheduling tool. To choose a style for each message from the server, she needs to know how many levels of seriousness and which kinds of problem to handle.

Errors arrive as a FHIR OperationOutcome, the resource used for all error responses, and each entry in its `issue` array has a `severity` and a `code`. The `fhir-developer` skill in Anthropic's experimental Claude for Healthcare plugin lists values for both in its resource examples reference. There are four severity values: `fatal`, `error`, `warning` and `information`. The listed code values number nine: `invalid`, `required`, `value`, `not-found`, `conflict`, `exception`, `processing`, `security` and `business-rule`. One issue from the skill's sample combines them like this:

```json
{"severity": "error", "code": "not-found", "diagnostics": "Patient/999 not found"}
```